**Q: What kinds of requests is the customize skill in the legal-clinic plugin for, and what argument does it take?**

The customize skill in the legal-clinic plugin of anthropics/claude-for-legal is meant for adjustments to an existing clinic profile. Its description lists the phrases that call for it: "change my [thing]", "new semester", "add a practice area", "update my config" and "customize".

The argument is either a section name or a description of the change you want. The skill's argument hint reads:

```
argument-hint: "[section name, or describe what you want to change]"
```

So after `/legal-clinic:customize` you can name a section of the profile, such as Jurisdiction or Semester, or describe the change in your own words.